**`client.beta.organization.workspaces.archive` (Anthropic Python SDK, beta)**

`client.beta.organization.workspaces.archive(workspace_id)` archives an organization workspace. The method takes the workspace ID as its only argument, sends POST /v1/organizations/workspaces/{workspace_id}/archive, and returns a `BetaWorkspace`. It is one of five methods on the beta workspaces resource, alongside `create`, `retrieve`, `update` and `list`. A `delete` method is not among them.

```python
# client: an SDK client
workspace = client.beta.organization.workspaces.archive(workspace_id)
```